Wanting Claude to reuse its work on a long style guide, a developer at a publishing house opens his request code and finds nowhere to put the setting. His user messages pass their content to the Claude API as a plain string:

```json
{"role": "user", "content": "Hi there!"}
```

That shorthand form has no place for the `cache_control` field, which is how prompt caching marks a cache breakpoint, the point up to which Claude stores its processing work. He has to switch to the longhand form, with an explicit text block, and set `cache_control` to `{"type": "ephemeral"}`:

```json
{
  "role": "user",
  "content": [
    {
      "type": "text",
      "text": "<the long style guide>",
      "cache_control": {"type": "ephemeral"}
    }
  ]
}
```

A text as short as "Hi there!" would never be cached, because caching has a model-dependent minimum length: 4,096 tokens for Claude Haiku 4.5.